The Trust Center is where Anthropic publishes its certifications, sub-processors and data-handling commitments. Those commitments include the availability of HIPAA-eligible offerings to customers who execute a Business Associate Agreement; HIPAA is a United States privacy framework. Anthropic's Enterprise AI Transformation Guide for Life Sciences lists the Trust Center among the resources that many life sciences customers have found useful.